**Which hash function to use**

Sana's fitness-coaching app already keeps a hashed form of each member's email address and name in its database. As she registers members with the Claude API, she wonders whether she must recompute those values with a particular algorithm before sending them.

She can send what she has. On `POST /v1/user_profiles`, the optional fields `external_user_details.email_hash` and `external_user_details.name_hash` hold hashes of the entity's email address and name. The platform computes them. Anthropic treats each as an opaque string and does not prescribe the hash function. Each value must be 1 to 255 characters long, so an empty string is too short.

```json
{
  "external_user_details": {
    "email_hash": "9f2c61ab07d4",
    "name_hash": "41be83c05a7e"
  }
}
```

Under the legacy `user-profiles-2026-03-24` and `user-profiles-2026-08-18` beta headers, `external_user_details` is not accepted.